**Our Claude Approvals policy has a rule with `"!pr/authors"`. On a pull request from a fork or outside contributor, who is able to satisfy it?**

A maintainer who isn't a known author of the change. In a Claude Approvals policy, a rule with `"!pr/authors"` has a seat, an approval the rule asks for, that excludes authors. On a pull request from a fork or an outside contributor, someone with write access can approve to fill that seat, provided Approvals doesn't know them as an author.

So look for a person with write access who isn't among the change's known authors and ask them to approve. If the **Claude Approvals** check's title instead reads **Cannot tell who wrote this change**, open the check's summary and follow the steps it gives.